# Code review: porting a Send Events call from the Claude API to Google Cloud

A developer moved a Claude Managed Agents script from the Claude API to Google Cloud (Anthropic managed). The script uses curl to post a user message to a session through the beta Send Events endpoint. The first draft kept `https://api.anthropic.com/v1/sessions/$SESSION_ID/events` and `Authorization: Bearer $ANTHROPIC_API_KEY` from the original.

**URL.** That address belongs to the Claude API. On Google Cloud (Anthropic managed) the host is `claude.googleapis.com`, and the path names the Google Cloud project, the location (`global` here) and the workspace ID before `/invoke/v1/sessions/$SESSION_ID/events`.

**Credential.** The header is still `Authorization: Bearer`, which makes this mistake easy to miss. Its value should be a Google access token, printed by `gcloud auth application-default print-access-token`, in place of the Anthropic API key.

**What stays.** The `anthropic-version: 2026-10-21` and `anthropic-beta: managed-agents-2026-04-01` headers carry over, as they do in the Claude Platform on AWS call. The body needs no change either. It is an `events` array around one `user.message` event whose `content` array holds a text block.

The approved version:

```bash
curl https://claude.googleapis.com/v1/projects/$ANTHROPIC_GOOGLE_CLOUD_PROJECT/locations/global/workspaces/$ANTHROPIC_GOOGLE_CLOUD_WORKSPACE_ID/invoke/v1/sessions/$SESSION_ID/events \
    -H 'Content-Type: application/json' \
    -H 'anthropic-version: 2026-10-21' \
    -H 'anthropic-beta: managed-agents-2026-04-01' \
    -H "Authorization: Bearer $(gcloud auth application-default print-access-token)" \
    -d '{
          "events": [
            {
              "content": [
                {
                  "text": "Where is my order #1234?",
                  "type": "text"
                }
              ],
              "type": "user.message"
            }
          ]
        }'
```